**Q: Our help desk likes to clear the Office add-in cache when something acts up. That only throws away cached manifests, so Claude users lose nothing, correct?**

That assumption is unsafe. The README of Anthropic's claude-for-msft-365-install plugin warns that `Wef` holds the Claude Office add-in's storage as well as the manifest cache. It advises exporting a user's data before anyone clears the Office add-in cache, on Windows especially, and also before a machine is rebuilt. The data lives in browser storage on the user's machine, and Anthropic does not back it up and cannot restore it into the add-in. On Windows the export command is:

```powershell
.\scripts\export-addin-data.ps1 -Out "$env:USERPROFILE\claude-export"
```

Treat that output folder as a secret, because it contains sign-in credentials and connector tokens.